Priyanka inherited a box of bar outlines from a cousin who took the traditional Uniform Bar Exam. Her own jurisdiction gives the NextGen Bar Exam, and she needs to know which of those outlines cover subjects that are still tested on their own.

The `bar-prep-questions` skill in the law-student plugin of Anthropic's claude-for-legal repository addresses this. It says that subjects no longer independently tested on the NextGen Bar Exam include Trusts & Estates, Family Law, Conflict of Laws and Secured Transactions. There is a qualification: some of their underlying concepts may appear inside integrated "foundational concepts and skills" questions. They are not, however, standalone tested subjects the way they were on the MEE, one of the three parts of the traditional exam. The skill also tells students to verify their subject list against the current outline from the NCBE, which developed NextGen.